A lawyer supporting a mobile app team is told that a proposed practice is "already in the policy" because the data type is listed. She suspects that the data type is only part of the comparison.

In direct query mode, where a user describes a proposed practice, the policy-monitor skill of the privacy-legal plugin (GitHub repository anthropics/claude-for-legal) compares it with the current privacy policy on six checks: data categories, purposes, third parties / subprocessors, retention, user rights, and disclosure / notice. A table sets what the current policy says beside the proposed practice, and each check gets a verdict: 🟢 Covered (green), 🟡 Gap (yellow) or 🔴 Conflict (red).

A practice can therefore be Covered on data categories and still show a Gap on purposes or a Conflict on retention. She runs `/privacy-legal:policy-monitor` with the description and reads all six rows.